**Q: Asked Claude Duet to build a slide deck. Where does it end up when it's done?**

Check the Make tab. In the phone app for Claude Duet (research preview), the proactive agent that keeps working while you're away, Make is one of the tabs at the bottom of the screen, and finished work appears there. That covers a slide deck, and also results like a research brief, a financial model, or a dashboard. Bigger results of this kind come back as files you can review and edit. If the deck isn't in Make yet, the Tasks tab shows what Claude Duet is working on and highlights tasks that need your input.